# Reported results versus forecasts in the Hume AI case study

Anthropic's case study on Hume AI contains two kinds of statement about voice AI. One kind reports what had already happened on EVI, Hume's voice-to-voice AI platform integrated with Anthropic's Claude. The other kind is prediction and opinion from Hume and its founder, Alan Cowen.

| | Reported results | Forecasts and views |
|---|---|---|
| Whose claim | The case study | Hume AI and Alan Cowen |
| Time frame | Already achieved | "In a few years" for the omnipresence forecast |
| Scale | Over 1 million distinct conversations | Voice AI "omnipresent" |
| Subject | EVI with Claude | Voice AI in general |

**Reported.** The headline metrics counted over 2 million minutes of AI voice conversations completed, while the body text put the total at nearly 2 million minutes. Conversations averaged 3 minutes, with many running past 30 minutes. Of users, 36% chose Claude, which was higher than any external large language model integrated with Hume's speech-language foundation model.

**Forecast.** Cowen predicted that voice AI will serve as the primary interface for human-AI interactions. He expected voice AIs to have human-level emotional intelligence and indistinguishable voices. "They'll speak all languages and be embedded in almost every software product, smartphone, and wearable," he said.

**View on trust.** Hume sees personalization as key to building trust as that future approaches. "People will need their own personal AIs," Cowen said. He argued that these should have recognizable voices, because recognizing an AI as one's own by its voice has a big psychological impact.